Priya runs support tooling for a software team and wants to check whether a language model can use her new issue-tracker connector. Her first test question asks how many open issues are currently assigned to the engineering team, with 47 recorded as the answer.

The MCP Server Evaluation Guide, found at `skills/mcp-builder/reference/evaluation.md` in Anthropic's anthropics/skills GitHub repository, uses this exact question as an example of a poor one. An evaluation here is a set of questions with known answers that a model must reach using an MCP server's tools. The count of 47 holds only until someone creates, closes or reassigns an issue. The question depends on "current state," which is dynamic, instead of stable data. Priya needs to rewrite it around data that will not move, so the recorded answer stays correct on every run.